Claude Platform on AWS is the AWS route that lists Claude Opus 5.6, Claude Sonnet 5.6 and Claude Fable 5.2 for compaction and preserved thinking. That beta lets the API summarize older messages while thinking blocks in the turns kept afterward can remain valid. Amazon Bedrock offers the same beta through the Messages API but includes none of those three models, so a developer on AWS who needs one of them should build on Claude Platform on AWS.